**Avoiding a sole tenant administrator in Claude for Government**

If only one person can open the tenant admin portal, that person is the agency's only holder of tenant-level access in Claude for Government. To prevent this, whoever sets up a new tenant should give at least one other person the tenant administrator role as part of getting started. That second administrator is added on the Admins page.